The morning after IT restricted company laptops to the LLM gateway, the service that relays Claude Code's model requests, a marketing analyst opens Desktop, signed in to claude.ai, and finds that his Cowork session is refused.

The cause is the `allowedProviders` key, which lists the providers a managed machine may use and requires Claude Code v2.1.285 or later. With Desktop signed in to claude.ai, a Cowork session running directly on the user's machine counts as `"anthropic"`. When an MDM policy or managed settings file omits `"anthropic"`, as `["customEndpoint"]` does, that session is refused.

IT can add the value:

```json
{
  "allowedProviders": ["customEndpoint", "anthropic"]
}
```

The change has a side effect. With `"anthropic"` included, the list also allows sessions sent to Anthropic directly, so local sessions are no longer confined to the gateway.